**Q: Do I really have to denylist every claude.ai connector one at a time? I want them all off in Claude Code.**

No. The `disableClaudeAiConnectors` setting turns off all the claude.ai connectors that Claude Code fetches itself, so you don't need a separate `deniedMcpServers` entry for each one. It also avoids a weakness of blocking by name: an entry such as `{ "serverName": "claude.ai Slack" }` matches the connector's display name exactly, and that name can change.

Note the scope. The setting covers connectors that Claude Code fetches itself. Connectors in cloud sessions and desktop app sessions have their own controls, so check those separately if your users work there.